**Decision guide: choosing a Claude API usage endpoint by the question being asked**

The Claude API's beta reference offers organizations several usage reports. The subject of the question and its time span usually settle which one applies.

*Is the question about Claude Code?* Use Get Claude Code Usage Report, `GET /v1/organizations/usage_report/claude_code`. It retrieves usage metrics for Claude Code users, aggregated by day. Anthropic describes it as enabling organizations to analyze developer productivity and build custom dashboards.

*Is it about Messages API usage in time buckets?* That report is at `GET /v1/organizations/usage_report/messages`. It shares the `usage_report/` prefix with the Claude Code report, but the Messages report is marked [Legacy].

*Does it concern the whole organization over several days?* `GET /v1/organizations/analytics/summaries` returns organization-wide activity summaries for a date range.

*Are token or dollar totals needed, divided by dimension?* Both options cover a date range. `GET /v1/organizations/analytics/usage` breaks out token usage by dimension, and `GET /v1/organizations/analytics/cost` does the same for cost in USD.

*Does it concern individual people on one day?* `GET /v1/organizations/analytics/users` lists per-user activity for a given day. It uses cursor-based pagination, so results are read page by page with a cursor.

*Does it concern projects on one day?* Two endpoints fit, and each returns per-project activity for a given day with cursor-based pagination. Get Project Usage is `GET /v1/organizations/analytics/projects`, and Get Chat Project Usage is `GET /v1/organizations/analytics/apps/chat/projects`.